A flag is the fallback home for code that times Claude API calls. New timing code normally belongs in the runner of the project's eval, the program that executes its quality tests. When the application has no logging of its own, the timing code is placed behind a flag. Those are the two locations to use when adding measurement code during latency work.